`skills/get` is the method in SEP-2640, the Model Context Protocol (MCP) Skills Extension created 2026-04-23, that returns one skill's entry by URI. It covers two cases that the listing does not serve. One is refreshing a single skill's entry, typically after a digest mismatch, without re-enumerating the catalog. The other is obtaining the entry of a skill that a partial listing omitted. A host never has to call `skills/get` to complete an entry that `skills/list` already returned.